A Node developer at a crossword-puzzle publisher needs a container setup where her agent can install npm packages and reach its configured MCP servers, with other outbound traffic blocked. She also has a note reminding her to pass a version string on each request.

Claude Managed Agents calls this setup an environment. In the TypeScript SDK, `client.beta.environments.create` takes a `name` and a `config` object:

```ts
const env = await client.beta.environments.create({
  name: "my_env",
  config: {
    type: "cloud",
    networking: { type: "limited", allow_package_managers: true, allow_mcp_servers: true },
  },
});
```

The SDK adds `managed-agents-2026-04-01` automatically on this call, so her note is unnecessary here. `type: "cloud"` uses containers in Anthropic's infrastructure. `limited` networking denies by default, and both flags default to `false`: `allow_package_managers` permits PyPI, npm and similar registries, while `allow_mcp_servers` permits the agent's configured MCP server endpoints without listing them in `allowed_hosts`.